**New to this. My POST to the Claude Code webhook channel example comes back 403, and I see something about `X-Sender`. Should my real bot use that header too?**

The example's sender gate is a likely cause. In `webhook.ts`, the sample Claude Code channel (a research preview MCP server that pushes events into a session), inbound POSTs must carry an allowlisted `X-Sender` value, and only `dev` is listed:

```ts
const allowed = new Set(['dev'])
const sender = req.headers.get('X-Sender') ?? ''
if (!allowed.has(sender)) return new Response('forbidden', { status: 403 })
```

Add `-H "X-Sender: dev"` to your curl command. Don't carry this into a real bridge, because it exists for local testing. A real one checks the chat platform's user ID, and it POSTs outbound messages to that platform instead of writing them to a server-sent events stream.